**Why a test API key might be ignored by the probe**

Exporting a test key in a shell that already holds an auth token does not make the preserved-thinking probe use that key. The Python script `drop_block_probe.py`, which checks thinking-block replay on models such as Claude Haiku 5.5, authenticates to the Claude API's `/v1/messages` endpoint in one of two ways. A value in `ANTHROPIC_AUTH_TOKEN` goes out as a bearer token, and a value in `ANTHROPIC_API_KEY` goes out as `x-api-key`. With the two set together, only the token is transmitted, so unset `ANTHROPIC_AUTH_TOKEN` to use the key.